Five minutes without data is the point at which Claude Code gives up on an API stream, as of version 2.1.105. The stream aborts and a non-streaming retry follows, replacing the earlier behavior of hanging indefinitely. The 2.1.105 changelog entry describes this as improved stalled API stream handling.